**Q: I'm building a voice assistant on Claude. It often calls a tool before saying anything. Does that tool call count as the first output when I measure latency?**

For voice, no. The wait that usually matters for a voice turn, as for a chat that streams, is time to first visible output. In general that metric runs until the first text or tool call appears, after any thinking. Voice narrows the definition to the first text, because a tool call isn't speech.

So on a turn where your assistant calls a tool before producing any words, keep the clock running until text arrives. The `/claude-api latency-optimize` workflow takes time to first visible output as its stated default for voice turns and streaming chats.